**Our laptops have locked-down outbound traffic. I figured allowing the BigQuery hostname would cover Claude Desktop's BigQuery connector. Is that enough?**

No, there are three hosts to allow. Devices that use the BigQuery MCP server from Claude Desktop on third-party inference need outbound HTTPS access to each of these:

- `bigquery.googleapis.com`
- `accounts.google.com`
- `oauth2.googleapis.com`

The first appears in the server's URL, `https://bigquery.googleapis.com/mcp`, and the second is the authorization server named in the entry. The rules have to apply to users' devices, because in this deployment each device talks to Google directly and Google data is not routed through Anthropic's infrastructure.